**Q: Beyond name and description, what else can go in a Claude skill's frontmatter?**

Anthropic's "The Complete Guide to Building Skills for Claude" lists three optional fields for a skill's YAML frontmatter. Use `license` if you are making the skill open source; MIT and Apache-2.0 are common choices. The `compatibility` field takes 1-500 characters and states environment requirements, such as the intended product, required system packages or network access needs. The `metadata` field holds any custom key-value pairs, and the guide suggests author, version and mcp-server, as in its example:

```yaml
metadata:
  author: ProjectHub
  version: 1.0.0
  mcp-server: projecthub
```